**Q: With auto mode on in Cowork, Claude will open a colleague's artifact without stopping to check with me, won't it?**

No, it asks first. Claude Code 2.1.257 changed the behavior in Cowork and in claude.ai cloud sessions: reading an artifact that isn't yours now always asks you before going ahead. Auto mode is not an exception, so the question appears even when that mode is active. The condition is ownership. The rule concerns artifacts that do not belong to you, such as your colleague's, and it applies in those two kinds of session.